Podcasters pay for a tool that turns episodes into show notes with Claude. Its developer wants each subscriber's registration with Anthropic to carry the tool's own account number and subscription tier, not just a blank record.

A user profile on Claude Platform, which lets Anthropic tell one end customer's requests apart from others, accepts optional details. A fuller body for `POST /v1/user_profiles` looks like this:

```json
{
  "external_user_details": {
    "entity_type": "individual",
    "country": "ES",
    "reference_id": "user-4821",
    "onboarded_at": "2026-03-15T10:00:00Z",
    "account_status": "active",
    "email_hash": "8fac453d04351152e705c17d1ce2a0f079400e2a0edf662e97d803427fd608c9"
  },
  "metadata": {
    "plan": "pro"
  }
}
```

Details about the customer sit in `external_user_details`, and the plan sits in `metadata`. All of these fields are optional, and Anthropic doesn't verify the details. The response returns the profile with its `uprof_` ID, just as it would for an empty `{}` body. The developer sends that ID on every request for that podcaster.